The Console session UI shows a Claude Managed Agents session live, which spares a developer from parsing the event stream during development. Its address is `https://platform.claude.com/workspaces/{workspace}/agents/sessions/{session.id}`. The value `default` fits `{workspace}` only when the API key belongs to the organization's Default workspace. Other keys need the workspace's ID, which the session response lacks, so it comes from the Console URL bar or a config value.

```ts
// TypeScript; workspace comes from configuration
console.log(`https://platform.claude.com/workspaces/${workspace}/agents/sessions/${session.id}`);
```